**MCP Inspector: Node.js requirement**

The MCP Inspector, the browser-based tool in the Python SDK for the Model Context Protocol (MCP) that tests and debugs servers, needs Node.js 22.19 or later. The requirement applies even though the inspector is launched through the Python SDK with `mcp dev mcp_server.py`. An activated Python environment is therefore only one of two prerequisites, and Node.js is the other.